After an admin removes a federated connection in Claude Tag, a credential issued earlier remains valid for the rest of its 10-minute life, because no early revocation exists for it. That credential is the Federated agent access identity token. Claude itself drops a removed gateway immediately and a removed authorization server or cloud role within about a minute, which is current behavior and may change.